**Zoom Meeting SDK native addon won't load in Electron. ABI mismatch is the first thing to check, right?**

Right. The Zoom plugin for Claude, a partner-built plugin in the anthropics/knowledge-work-plugins repository, puts Electron/Node ABI (application binary interface) compatibility first on its troubleshooting list for native addon load failures. Two more steps follow. Rebuild the native modules for the Electron version your app uses, and then confirm that the platform binaries are present in the package and runtime paths. The last check concerns missing files, so it is a separate matter from a version mismatch.